**Questions and answers: finding your way around Claude Academy's MCP course**

*Does Claude Academy have a course on the Model Context Protocol (MCP)?*
Yes. It is called "Introduction to Model Context Protocol". Its outline has four parts: Introduction first, then Hands-on with MCP servers, then Connecting with MCP clients, with Assessment and wrap up at the end.

*What does the course open with?*
"Introducing MCP" is the first lesson, and "MCP clients" is the second. Together they make up the whole Introduction part.

*I am interested in the server side. Which lessons should I look for?*
Go to the second part, Hands-on with MCP servers. It consists of "Defining tools with MCP" followed by "The server inspector", two lessons in total.

*How many quizzes are there, and how long do they take?*
There is a single quiz, "Final assessment on MCP", with a listed time of 5 minutes. In the course sequence it falls between two lessons: "Prompts in the client" precedes it and "MCP review" follows it.

*Is the review lesson placed ahead of the quiz?*
No. The quiz comes first in the Assessment and wrap up part, and "MCP review" is the lesson after it.

*Is there a badge?*
The outline of "Introduction to Model Context Protocol" ends with a completion badge, listed below the quiz and the review lesson.